**What is freee trying to do with AI? I saw they had a Code with Claude session.**

In that Code with Claude session, freee Co-Founder and CAIO Ryu Yokoji presented how freee is rebuilding its product from the ground up. The company's stated target is to become the SaaS (software as a service) product that AI finds easiest to use. freee describes the purpose of the rebuild in terms of what the customer sees: back-office work finishes itself, and only the outcome reaches the customer. This is freee's stated aim for a rebuild that the session's description presents as under way.